The grace period for an unavailable bucket in Enterprise Frontier Safeguards (EFS, in beta) lasts up to 24 hours on Claude Models on Google Cloud (Google managed). Once it ends, requests from the end customers who use that bucket are refused on the models that EFS covers. A separate limit governs data: any record that can't be written within 72 hours is lost. The platform should restore access to the bucket and inform its Anthropic account team right away.